**`inferenceBedrockProfile` and Code sessions over SSH**

`inferenceBedrockProfile`, the AWS profile name key in Claude Desktop on 3P (third-party inference), also governs Code sessions over SSH to a Linux or macOS host. Such a session signs in with the host's own profile of that name, so each user needs the profile on each host. One exception applies: with `claudeCodeProcessWrapperEnabled` on, a host's launcher leads. The profile should be given inference access only, because the `aws` commands that Claude runs on the host use it too.